A note-taking app lets users choose which Claude model summarizes their notebooks. To warn people when a notebook is too large, the developer keeps a hand-typed JSON file listing each model's limits, and updating it means rereading documentation by hand.

The Models API can replace that file. For Claude Fable 5.2 (`claude-fable-5-2`), both limits and capabilities can be queried programmatically through it, so the app's code can look up what the model supports instead of trusting numbers someone typed in.

Claude Fable 5.2's published limits include a context window of 1M tokens and a maximum output of 128K tokens. With the Models API, the developer has the app query the model's limits and capabilities, drives the size warning from the results, and retires the hand-maintained table.